An engineer at a freight-tracking company is writing a runbook for restricting the organization's Claude access to company networks. Before she hard-codes screenshots and expected behavior into the document, her manager asks two things: how stable is this control, and which terms govern it?

The control is IP allowlisting, which lets covered requests reach an organization only from IP ranges that it trusts. It is currently in beta. Anthropic offers it under the agreement that the organization already has with Anthropic, for example the Commercial Terms of Service (https://www.anthropic.com/legal/commercial-terms) and the Service Specific Terms (https://www.anthropic.com/legal/service-specific-terms). Both the settings and the behavior of IP allowlisting can change while the beta lasts. Her runbook should therefore mark the feature as beta and treat the steps it records as subject to change.